**What to send after a fallback picks a different model**

Send everything. A conversation that began on Claude Sonnet 5.6 and continues elsewhere, or that arrives at Claude Sonnet 5.6 from another model, should still go out with its complete history. It may contain reasoning that the receiving model is unable to read, but that reasoning adds nothing to the bill, because the Messages API removes those thinking blocks itself. Routers, rollbacks and fallbacks all follow this rule, and each counts as a model switch.